**How to build and run a sequence with Reply.io MCP for Claude**

Reply.io MCP for Claude is a plugin that connects a Reply.io account to Claude. These steps follow an outreach sequence from creation to archive and name the plugin's listed tools whose names match each stage.

1. Ask Claude to create the sequence. The plugin supports building one from scratch.
2. Add the steps. Both email steps and LinkedIn steps are supported, and A/B variants can be added. The tool list includes `reply_add_sequence_steps`.
3. Set the schedule and the sending accounts. The related tools are `reply_assign_schedule_to_sequence`, `reply_assign_email_account_to_sequence` and `reply_assign_email_account_to_sequence_contacts`.
4. Put contacts into the sequence. The plugin lists `reply_add_contact_to_sequence` and also `reply_change_status_in_sequence`.
5. Start the sequence, and pause it when needed. If it is not sending, ask Claude to figure out why.
6. Review the results. Claude can pull a sequence's stats and compare performance across sequences, and `reply_compare_sequence_performance` is among the tools.
7. Hand the sequence to someone else or retire it. The matching tools are `reply_change_sequence_owner` and `reply_archive_sequence`.

Expect a question from Claude at step 7. The plugin's marketplace listing names archiving a sequence and changing its owner as examples of high-impact actions, and says that Claude checks with the user before carrying them out.